Sandbox code can leave itself with no usable credential: it deletes the old one with the session organization's key, which the restrictions do not block, and then its request to create a new one fails. Archiving has the same effect, and doing either to a whole vault makes every credential inside unusable. Since the create step can be rejected whatever key is used, run the removal and the creation from a developer machine, CI or a server. This is the vault replacement warning for `limited` cloud sandboxes in Claude Managed Agents (beta).